A film production app breaks scripts into scene lists, streamed as JSON from Claude Opus 5.6. Its proxy closes any connection that stays silent for 20 seconds, and long scripts keep getting cut off. The first request after a schema change also feels slow.

Structured outputs on the Claude API explain both delays. A new schema incurs a one-time compilation cost on its first request, and later requests with the same schema use a 24-hour cache. Claude Opus 5.6 and Claude Sonnet 5.6 can compile the same JSON output schema again later, so a slow start can recur.

The stream itself arrives in larger pieces, and during a long pause the pings can be 30 seconds apart. A 20-second idle timeout can therefore drop a working stream. Set it above 30 seconds with room to spare.